A model name alone does not go straight into a Claude Managed Agents agent definition in Go; it gets wrapped first. To run an agent on `claude-opus-5-6`, put that string in an `ID` field and pass the enclosing value as `Model` to `client.Beta.Agents.New`. The wrapper type is `anthropic.BetaManagedAgentsModelConfigParams`.

```go
model := anthropic.BetaManagedAgentsModelConfigParams{
    ID: "claude-opus-5-6",
}
params := anthropic.BetaAgentNewParams{Name: "Test Writer", Model: model}
```